**I'd like to cap how long Claude sits waiting on a slow job. What unit and range does the wait tool's limit accept?**

Set `max_wait_seconds` on the wait tool's entry. The wait tool is how Claude waits for an async tool call's result on the Claude API, and this optional field gives the longest that one wait can last. The value is an integer number of seconds, from `1` up to `86400`. A ten-minute cap looks like this:

```json
{ "type": "wait_20261101", "name": "wait", "max_wait_seconds": 600 }
```

The limit applies per wait. Be aware that the API only tells Claude the value and doesn't enforce it, so applying the limit is your application's job.